**Q: The Claude Cookbook's Claude Agent SDK research agent is written in Python. I assumed I'd have to port it to another language before it could run on Cloudflare. True?**

No port is needed, because Cloudflare Containers uses the same `hosting/Dockerfile` from the "Hosting your agent" notebook. Point `wrangler.toml` at that Dockerfile and define a small class that extends `Container`:

```js
// wrangler.toml points at hosting/Dockerfile
export class Agent extends Container { defaultPort = 8000 }
```

Setting `defaultPort = 8000` matches the port the deployment exposes, and you get a URL to call. The Python agent inside the image stays as it is. Mount something at `/data` so sessions persist.